# Worked example: reading a `PreToolUse` input in the Python Agent SDK

Suppose that a hook callback in a Python Agent SDK (`claude-agent-sdk`) program is registered for `PreToolUse`, the event called before a tool executes. The goal is one trace line for each upcoming tool call. This helper builds it from the `PreToolUseHookInput` dictionary that the callback receives:

```python
def trace_line(hook_input: dict) -> str:
    parts = [
        hook_input["session_id"],
        hook_input["cwd"],
        hook_input["tool_use_id"],
        hook_input["tool_name"],
        str(hook_input["tool_input"]),
    ]
    if "agent_id" in hook_input:
        parts.append(f"subagent={hook_input['agent_id']}")
        parts.append(f"type={hook_input.get('agent_type')}")
    if "effort" in hook_input:
        parts.append(f"effort={hook_input['effort']['level']}")
    return " | ".join(parts)
```

**First two entries.** The session identifier and the working directory come from `BaseHookInput`, whose fields belong to every hook input type. They are always there as strings, as is `transcript_path`, the location of the session transcript file.

**Next three entries.** These are declared by `PreToolUseHookInput`: the unique identifier of this tool use, the name of the tool that is about to run, and its parameters as a `dict[str, Any]`.

**Subagent block.** `agent_id` and `agent_type` are optional strings that show up when the hook fires within a subagent. `PostToolUseHookInput` and `PostToolUseFailureHookInput` offer the same pair, so this block can be reused for those events.

**Effort block.** The optional `effort` key has the type `HookEffort` and states the effort level in force as the hook runs. With the value `{"level": "high"}`, the line ends in `effort=high`. When the key is absent, that part is left off.